**Comparison: FDA and EU Datasets in Rhizome AI**

Rhizome AI, a regulatory research plugin in the Claude Marketplace, describes one group of datasets for the FDA and another for the EMA and EU. The table sets the two groups side by side, using the items that its listing names.

| Kind of material | FDA | EMA and EU |
|---|---|---|
| Product records | Drug, biologic and device approvals (Drugs@FDA, Purple Book, Orange Book, 510(k)/De Novo, PMA) and DailyMed labels | EPARs and EUDAMED |
| Guidance | Guidance, including product-specific guidance | Guidelines and MDCG guidance |
| Committees | Advisory committees | Committee documents |
| Designations and decisions | Orphan designations | Orphan and PIP decisions |
| Trials | Clinical trials | CTIS and EU CTR trials |
| Rules | CFR and Federal Register | EudraLex |

Several further items appear in the FDA group only. These are CRLs, warning and untitled letters, 483s and inspections, and recalls.

FDA adverse event data is listed separately from this FDA group. The two adverse event databases, FAERS and MAUDE, belong to the additional databases that Rhizome's Enterprise accounts can search. Health Canada's clinical study reports (PRCI) are in that same Enterprise set. A question about an FDA recall therefore falls within the general datasets, while a search of FAERS or MAUDE falls within the Enterprise databases.